Someone building with the Claude Agent SDK who wants to see Claude handle Excel files and spreadsheets has a dedicated example among Anthropic's demo applications. After cloning the `anthropics/claude-agent-sdk-demos` repository, that person changes into `excel-demo`, the folder for the Excel Demo, and follows the setup steps there. This is demonstration code to run locally during development, and it is not intended for production deployment or use at scale.